**Where does the agent token signing key live, and does it move on a Compose upgrade?**

*I inherited a Docker Compose install of self-hosted Claude Managed Agents with agent identity set up. I've unpacked the new release into a fresh directory. Will it find the signing key by itself?*

You have to bring the key along. The key that signs agent tokens is stored in the `agent-identity` directory, and each upgrade on Docker Compose takes two manual steps:

1. Copy `agent-identity` to the new Compose directory with `cp -a`. If root owns the directory, put `sudo` in front of the command.
2. Repeat the `volumes:` edit for agent identity in the new `docker-compose.yml`. Since you inherited the install, look in the old `docker-compose.yml` to see what was edited.

Both steps recur on every upgrade.